**Turning links off with `FORCE_HYPERLINK` in Claude Code**

`FORCE_HYPERLINK` can disable Claude Code's clickable terminal hyperlinks as well as enable them. The values `0`, `false`, `no` and `off` render all hyperlinks as plain text, including the footer PR or merge request badge and long sign-in URLs, which are otherwise always links. The version matters for three of those values: before Claude Code v2.1.314, `false`, `no` and `off` had the opposite result and enabled hyperlinks.

```bash
export FORCE_HYPERLINK=0
claude
```